Three months after a feature ships, a product manager can't find any record of why it was built that way, and a new hire is asking. CodeRabbit's Claude-based planning system produces a document that serves this purpose. As Anthropic described on May 27, 2026, its output is a collaborative product requirements document (PRD): a plan created with full context, validated by stakeholders across the team, and reviewed before implementation starts. Claude Code picks up that plan and uses it to generate a fine-grained implementation plan. The plan remains as a shared artifact capturing what was decided and why. That helps teams avoid rework, validate later that the output matched the original intent, and onboard new engineers.